**`chat_history` in the Claude LangChain XML agent**

`chat_history` is one of the inputs mapped into the LangChain XML agent in the Claude Cookbook's Python tutorial "Claude RAG agents with LangChain v1" (March 14, 2024, langchain 0.1.11). It carries the previous conversation into the agent. A code comment gives the reason for including it: when it is missing, tool usage has no context of previous interactions. The entry in the agent's input dictionary reads:

```python
# without "chat_history", tool usage has no context of prev interactions
"chat_history": lambda x: x["chat_history"],
```